How much model access an organization gets under Zero Data Retention (ZDR) depends on which arrangement it has. One arrangement reaches Claude's most capable models, is checked by automated safety monitoring that Anthropic runs, and writes Sealed Safety Data (encrypted prompts, responses, and model reasoning) to the customer's bucket; that is the Enterprise Frontier Safeguards (EFS) beta for eligible organizations. The other gives only limited model and capability access, performs no automated safety monitoring, and keeps no Sealed Safety Data at all; that is Legacy ZDR.